In a text adventure game built on the Claude API, the function that opens a new story has its own request settings, and a different function handles each later player move. The developer turned on automatic retries for refused requests in the first function only.

That retry feature is server-side fallback, a beta that uses the `fallbacks` parameter. In a multi-turn conversation, its beta, `server-side-fallback-2026-07-01`, must stay on every request. The reason is the message history: once a turn falls back to another model, the history can hold a `fallback` block, and a request without the beta is rejected for containing one. The result is a 400 `invalid_request_error` that begins `messages.{i}.content.{j}: Input tag 'fallback' found using 'type'`.

For the game, both functions need to send the beta. Setting it in one shared place covers the opening scene and all the moves after it.